**Major version of the Anthropic PHP SDK**

The major version of the Anthropic PHP SDK determines which Claude API version its requests use. All Claude API requests run on some API version, and for this SDK it is the one that was current at the time the installed major version was released. Adopting a new API version means upgrading the SDK to a new major version. Version 1.0.0, for example, is the first to use `2026-10-21`.